To report an MCP tool's failure within a result object, TypeScript code can catch the exception and return `isError: true` together with a text item. That text includes `error.message` and a next step for the caller, here a filter that reduces results. The success path returns only `content`.

```typescript
try {
  const result = performOperation();
  return { content: [{ type: "text", text: result }] };
} catch (error) {
  return {
    isError: true,
    content: [{
      type: "text",
      text: `Error: ${error.message}. Try using filter='active_only' to reduce results.`
    }]
  };
}
```

This `try`/`catch` pattern is the example given by the MCP Server Best Practices reference of the mcp-builder skill in the `anthropics/skills` repository.